The address api.pagespool.com is the one that Pagespool for Schemdraw connects to. Pagespool for Schemdraw is one of two components bundled in a Claude marketplace plugin for drawing circuits; the other component is called circuit-diagram-maker. Together these two make up everything listed as included in the plugin Circuit Diagram Maker, whose drawings of described circuits come as files to print and are not tested or checked for safety.